# Review: a scheduled task in Claude Desktop that pulls from Azure DevOps

**Plan under review.** A scheduled task on a Windows computer runs `git` over SSH against an Azure DevOps repository, then connects to an old build server that supports only a DSA key. The author also opens Code sessions on that server over SSH, and ends unwanted runs by quitting the app. The comments rest on Claude Desktop v19.39161.1 (2026-12-17).

**Comment 1: switch the repository URL.** That release warned that `git` over SSH with Azure DevOps and AWS CodeCommit could stop as early as January 4, 2027, for commands in chats and tasks. Use an `https://` URL for the repository.

**Comment 2: the build server is at risk for the task.** The release deprecated connections from commands in chats and tasks to servers that support only the original Diffie-Hellman (DH) or a DSA key. The earliest stop date was also January 4, 2027.

**Comment 3: the Code tab has a separate deprecation.** From January 4, 2027, Claude may not connect to SSH hosts that need a DSA key or offer nothing but `diffie-hellman-*` key exchanges. A second date concerns some Windows computers, which use the app's built-in SSH client: from February 1, 2027, that client may drop `ecdh-sha2-nistp256` and `curve25519-sha256`.

**Comment 4: quitting does not end a run.** The release changed tasks and scheduled runs on the computer that a quit, an update or a crash interrupted. If the interruption was within the last 24 hours, they continue when Claude starts again or when they are opened. Pressing Stop ends a task for good.